**Fast reset or per-session worktree**

A pre-warmed clone, meaning one the operator supplies in advance, helps a Claude Code self-hosted runner to different degrees. In one mode, the runner works directly under `--base-dir`: it fetches the ref, detaches `HEAD` and does a hard reset, finishing almost at once if little changed. In the other, every session gets its own worktree, checked out from the canonical clone after a fetch, so only the download is avoided. Both describe a runner without a `checkout` hook. The first mode is `--capacity 1`, and the second is any higher `--capacity`. Self-hosted environments are in public beta for Team and Enterprise plans.